**Every genuine event rejected**

Ingrid, a junior developer at a coaching startup, copied the signature check from the partner-built Zoom plugin's REST + webhooks chaining guide into her existing Express app. Now each real Zoom event gets a 401, although her secret is correct. Her app kept its plain JSON setup.

The Zoom webhook signature is computed over the raw request body, and the guide's check reads that text from `req.rawBody`. If nothing sets that property, the check falls back to an empty string, so the digest covers the wrong message. The guide's example captures the body with the `verify` callback of `express.json`, storing the buffer as a UTF-8 string:

```js
const app = express();
app.use(express.json({
  verify: (req, _res, buf) => {
    req.rawBody = buf.toString('utf8');
  },
}));
```

Handlers still read parsed fields from `req.body`, while the signature message uses `req.rawBody`.